**A market dataset analyzed in a day and a half**

A day and a half replaced about a week as the time needed to analyze one market dataset once Claude was used, and the script that processed the data went into production. The dataset served research on Sudan by Prosper Global, a global humanitarian organization. These details are reported in the Claude customer story about Prosper Global, among its results for monitoring, evaluation, and learning (MEL) work.